**Turning Anthropic's human review on or off for a Workspace**

Whether Anthropic's human review applies to a Workspace's inference data is expressed as an object whose `type` is `"enabled"` or `"disabled"`. The beta Workspaces API on the Claude platform uses this shape twice. The object that sets the choice is `BetaAnthropicHumanReviewParam`, and the object that represents the Workspace's human review setting is `BetaAnthropicHumanReview`.

```json
{"type": "disabled"}
```